**Q: For `user.custom_tool_result` in Claude Managed Agents I was going to set `content` to a plain string and reference the call with `toolUseID`. Right for PHP?**

Both need changing. The event has three keys: `'type'` is `'user.custom_tool_result'`, `'customToolUseID'` holds the `id` of the `agent.custom_tool_use` event being answered, and `'content'` is an array of blocks. The name `toolUseID` belongs to the tool confirmation event instead.

```php
$result = [
    'type' => 'user.custom_tool_result',
    'customToolUseID' => $event->id,
    'content' => [['type' => 'text', 'text' => 'All 42 tests passed.']],
];
$client->beta->sessions->events->send($session->id, events: [$result]);
```

Look at the call's `evaluated_permission` before you get this far. A result must never be sent for a call marked `deny`, and that tool must not be run either. A call marked `ask` has to be confirmed before the tool is run.